**Narrowing down a server that won't start**

A data analyst, Soo-jin, points her chatbot at a colleague's Python tool server and never reaches the chat prompt. She cannot tell which program is at fault. Her chatbot is the TypeScript client from the Model Context Protocol (MCP) tutorial "Build an MCP client", which starts the server from a command that she supplies.

The first step is to run the server command on its own and check that it starts. If relative paths aren't working, she switches to absolute paths.

Her colleague's server is a `uv` project, so one more rule applies. It should be launched with `uv --directory <folder> run <file>`, which makes it run with its own dependencies. Once that command works alone, she passes it to the client:

```bash
node build/index.js uv --directory /path/to/server run server.py
```